**Q: My Claude Code settings already have a `PostToolUse` hook. To add a notification hook, I just paste the example's whole `hooks` block in place of mine, right?**

No, don't replace the object. A Claude Code settings file has a single `hooks` object, and every event name is a key inside it. Add `Notification` as a sibling of `PostToolUse`, as in this macOS example:

```json
{
  "hooks": {
    "PostToolUse": [
      {
        "matcher": "Edit|Write",
        "hooks": [{ "type": "command", "command": "f=$(jq -r '.tool_input.file_path') && npx prettier --write --ignore-unknown \"$f\"" }]
      }
    ],
    "Notification": [
      {
        "matcher": "",
        "hooks": [{ "type": "command", "command": "osascript -e 'display notification \"Claude Code needs your attention\" with title \"Claude Code\"'" }]
      }
    ]
  }
}
```

Both events now sit side by side, and your existing entry stays as it was.